Several minutes after a music school's scheduling agent changed its room list with a shell command, the file still shows the wrong rooms. The developer expected the original to return within seconds, since the list is meant to be reference material.

In a Claude Managed Agents self-hosted sandbox (beta), the list is a memory store attached with `access: "read_only"`. A `bash` change there stays local, and a sync alone does not revert it. The changed file remains until one of two things happens:

- That memory gets a new version in the store, and the next sync by the worker (the process that downloads and syncs stores) overwrites the file with it.
- The worker finishes with the session and removes the directory.

Giving that memory a new version in the store therefore repairs the running session at its next sync. The store never receives the shell edit.